**Submissions in the developer portal: taking a plugin back**

**Submissions** is the list in the developer portal at claude.ai/directory/manage from which a developer opens a plugin sent to Anthropic's directory. From the plugin's page, the submission can be taken back at any stage, and the portal shows a different control depending on how far it got. An unsubmitted draft shows **Delete draft**. A submission that is in review and was never published shows **Withdraw submission**. A plugin that is live in the directory shows **Delist plugin**.